Defenders who chase one threat at a time stay reactive, and Zero Trust principles give them a more durable foundation. That is the position Anthropic takes after surveying the attacks facing AI agents, drawing on threats that OWASP identifies: supply chain risks, memory and context poisoning, abuses of identity and access privileges, hijacking of tools and resources, and prompt injection, among others. The survey appears in the guide "Zero Trust for AI Agents," in the chapter titled "Current threats to agentic systems."